`managed-agents-secure` is a read-only subcommand of the `claude-api` skill, the Agent Skill with reference material for the Messages API and Claude Managed Agents (beta). It takes an agent's settings and checks them against the guide "Secure your Managed Agents deployment", leaving those settings as they are. The subcommand is part of the skill as bundled with Claude Code, where it is typed like this:

```text
/claude-api managed-agents-secure
```